An engineering lead has heard that a different language model might be both good and affordable, but his app already runs on another one. He doesn't want to switch on reputation alone and asks how a growing company might decide.

Anthropic's customer story about Gamma, an AI-powered presentation platform, shows one way. The story says that Gamma's team was initially drawn to Claude for its state-of-the-art performance and its cost-effective price point. Cost mattered because it had become a concern as the company's viral growth continued to scale. Gamma decided to run an A/B test, a comparison of two versions, with Claude 3 Haiku on one side and its existing large language model solution on the other. The team shipped the new version of its app to production after that test came out positive.